**Q: My manager wants to know why we'd bother tagging people who join Zoom meetings through our site. What would we actually do with those IDs?**

The tag you mean is a tracking ID, a `trackingId` value passed when a user joins a meeting through Zoom's Meeting SDK Web. Four use cases are listed in the Meeting SDK Web reference of the partner-built Zoom plugin, which lives in Anthropic's knowledge-work-plugins repository on GitHub. The first is analytics and reporting. The second is user identification across meetings, meaning you recognize the same person in separate meetings. Integration with your own user database is the third, and conversion tracking is the fourth.